The handler behind a recipe-planning app was written on the assumption that a request to make a file always names a new one. Then a request arrives for `/memories/pantry.txt`, which was saved last week, and the developer has to decide what to do with it.

This case is expected with the memory tool on the Claude API, which lets Claude keep files across conversations through operations that the application runs. The tool description that Claude reads says that the `create` command "creates or overwrites" a file, so `create` calls on existing paths should be planned for.

Two responses are acceptable. The reference behavior is to refuse and return `"Error: File {path} already exists"`, here `Error: File /memories/pantry.txt already exists`. Replacing the old contents with the new `file_text` is also a valid implementation choice. The developer picks one and implements it in the handler.